**How to Run a First AI-Native Change**

Step 3 of Anthropic's article "The path to an AI-native SDLC" assumes a team has already picked its bottleneck (the stage with the longest wait), recorded a baseline, and built an eval set, meaning test cases that define correct results for the team.

1. **Choose one real change.** Apply the solution with the team's own code and controls. The step ends when the change is in production and can be compared to the baseline.
2. **Prepare.** A workshop where the team builds a feature together is one option. Check preparations two days before. If documents or test cases are missing, change the use case, because the workshop leaves no time to create them.
3. **Work by hand first.** Prompt each step yourself, then automate the steps that work reliably. Write a policy as a skill before enforcing it, and use a hook for each rule that has no exceptions. Stay at this stage until the agent catches your past bugs.
4. **Move to shadow mode.** Grade the new agent on the eval set, let it assess live changes without acting, and compare its output with the team's decisions. Continue until it misses nothing serious that reviewers catch.
5. **Automate.** Claude reviews before a person approves; pause if reverts rise. Rerun the eval set whenever a rule, a skill or the model changes.
6. **Judge the pilot after 30 days live.** Add teams only if the speed target is hit and reverts stay flat. When speed is met but the revert rate is up, add tests for the missed bugs. When shipping takes longer but reverts are not up, recheck the bottleneck. When it takes longer and reverts are up, return to shadow mode.